Batches, threads, compaction and Managed Agents are the four Claude Platform features for which Anthropic spells out how a refusal shows. A refusal is the response to a refused request, and code that uses any of these features can encounter one. The description is given feature by feature, next to the general account of a refusal's fields and of when a refusal arrives.